An online-course company runs its code-grading agent on Docker Compose for staging and on Kubernetes for production. The developer shuts the staging stack down over the holidays and deletes old production conversations, expecting the agents' working files to vanish in both places.

With self-hosted Claude Managed Agents, each session's `/workspace` data can survive both actions. On Docker Compose, the files sit in a volume on the Docker host until the stack removes that volume, and a stopped stack removes no volumes. Meanwhile, everyone in the host's `docker` group can read them, including clones of private repositories. On Kubernetes, the session's `/workspace` volume can stay after the session is deleted.

Before the break, the developer should check who belongs to the staging host's `docker` group, count on the running stack rather than a stopped one for volume removal, and check the cluster for volumes left by deleted sessions.